**Q: I'm new to this and not sure how to phrase things. What would I actually type to Claude once Greenhouse is connected?**

Ordinary sentences work as the request format, since the Greenhouse connector is built for plain language. Its listing in the Claude marketplace gives three example prompts:

- "Which candidates for the backend engineer role have been in Onsite for more than two weeks?"
- "Summarize the scorecards for Priya's final round"
- "Create an opening for the new Design Lead role in our London office."

The first finds candidates who have spent more than two weeks in the Onsite stage for a role. The second condenses the scorecards from one candidate's final round. The third creates an opening for a new role in a specific office.